A security reviewer at a game studio raises a sharp question: even if the AI assistant itself is confined, what about the install script it launches, and the programs that script starts in turn? For Claude Code's sandboxed bash tool, described by Anthropic on October 8, 2025, the limits are enforced by the operating system. Anthropic built the sandbox on OS-level primitives such as Linux bubblewrap and macOS seatbelt. The restrictions cover not just Claude Code's direct interactions but also any scripts, programs or subprocesses spawned by a command. An install script started from a sandboxed command therefore falls under the same filesystem and network boundaries, meaning the same limits on directories and on servers, as the command that launched it.